After an update that sets `requests_per_minute` to 2000 and clears the only other override, `input_tokens_per_minute`, a Claude workspace's response lists just `requests_per_minute`. The Rate Limits API in the Admin API reports only the overrides remaining on the group, so clearing all of them produces an empty `limits` array. The returned object is the group's entry, matching one element of `data` from the workspace list endpoint, and its `type` is `workspace_rate_limit`.